Claude in Excel was the tool that Montgomery County Food Bank's sourcing team used to review one partner agency's food purchases: what it bought, where, and at what price. Those prices were compared with the at-cost rates the food bank gets from retail partners. Anthropic's case study reported that this agency, the first to buy its food through the food bank, spent 40% less to serve the same neighbors.